**Q: What's Benchling's view of how Anthropic approaches AI for research, and what does Benchling say it brings?**

Benchling's position, quoted on Anthropic's Claude for Life Science Teams page, is that "AI in R&D only works through an ecosystem." It said Anthropic is doing this right by bringing together the best technologies while putting access, governance and interoperability first. As for its own role, Benchling called itself uniquely positioned to contribute, saying that for more than a decade scientists have trusted it as the source of truth for experimental data and to modernize their workflows. Benchling added that it is now building AI that powers this next chapter of R&D.